**Claude Cowork for data work: what can it do?**

Claude Cowork handles statistics, charts, and data preparation. On the statistical side, it can run outlier detection, cross-tabulation, and time-series analysis on your data files. For visualization, it generates charts from your data. For preparation, it can clean, transform, and process datasets.

Cowork is designed for multi-step work, so these can go together in one request, such as "Clean this sales dataset, flag the outliers, and chart revenue over time." It's available on paid plans (Pro, Max, Ultra, Team, and Enterprise) and needs no terminal. Shell commands and code that Claude writes run in an isolated environment on Anthropic's servers, separate from your computer.